Only one header's value may be changing during a rotation, yet the request still has to name all the headers that the credential needs, each with its value. The reason is that a list sent in an update overwrites the stored list and isn't added to it. This replacement rule covers every list in a Claude Tag Bundle credential update, and for a `bearer` credential it governs `headers` in the `auth` object. It belongs to the Claude Tag API, a beta for Claude Enterprise organizations only.